The rate limit on Claude token counting stands apart from the rate limit on message creation. Token counting is the `messages/count_tokens` call that estimates input tokens, and message creation is the call that actually gets a response from Claude. Usage of one is never charged against the limit of the other. Running counts at a high rate leaves the message creation limit untouched, and a busy stream of message requests takes nothing from the requests per minute available for counting.